**Does the event stream for a Claude Managed Agents session replay earlier events when I connect? I figured the order of send and stream wouldn't matter.**

Order matters, because the stream does not replay. It delivers only the events that occur after it opens, so anything that happens between sending a message and connecting will not come through it. The pattern to use is called stream-first: open the stream, send the message while it is live, then iterate. In the Python SDK:

```python
with client.beta.sessions.events.stream(
    session_id=session.id,
) as stream:
    client.beta.sessions.events.send(
        session_id=session.id,
        events=[{"type": "user.message", "content": [{"type": "text", "text": "Review the auth module"}]}],
    )
    for event in stream:
        ...  # process events
```

A stream can also fail, or end with no error before the turn is over, so reconnect until you read the status that ends the turn.